**Do I have to climb the Sonnet versions one at a time?**

*We have Claude API scripts on Sonnet 3, 3.5, 3.7 and 4. I assumed each one upgrades to the next number up.*

They don't, because all of those models are retired and requests to them fail. Anthropic recommends a single target for them, `claude-sonnet-5-5`. It replaces `claude-3-sonnet-20240229` (retired July 21, 2025), `claude-3-5-sonnet-20240620` and `claude-3-5-sonnet-20241022` (both retired October 28, 2025), `claude-3-7-sonnet-20250219` (retired February 19, 2026) and `claude-sonnet-4-20250514` (retired June 15, 2026). That makes five IDs with one destination. Claude Sonnet 4.5 is the exception: if any script names `claude-sonnet-4-5-20250929`, its recommended replacement is `claude-sonnet-5-6`. The dates are those of Anthropic-operated platforms, the Claude API included.